What should the application do when the agent wants to show a user something mid-task? A developer building a video-editing assistant on Claude Fable 5 wants a drafted caption to reach the editor's screen character for character, and he is unsure what his tool handler has to compute.

With a client-side send-to-user tool, the handler does very little, because the tool's input is itself the message to display. When Claude calls the tool, the application takes two steps:

1. Render the input directly in the UI.
2. Return a simple acknowledgement as the tool result.

Tool inputs are never summarized, so the caption arrives intact, and the agent carries on without ending its turn. The system prompt still needs an instruction to use the tool, as Claude Fable 5 rarely calls it otherwise.